**The `self-hosted-files-2026-12-09` beta**

`self-hosted-files-2026-12-09` is the beta that clients add when they use the Files API, which is in preview, on a self-hosted Claude Managed Agents server. Uploading otherwise works as it does on the hosted service. The requirement covers more than uploads: a request that uploads, lists, reads, downloads, or uses a file without this beta gets a `400` error from the server. As an HTTP header, it looks like this:

```text
anthropic-beta: self-hosted-files-2026-12-09
```